**Q: I see a "More sources" file under the content-strategy skill in Anthropic's Small Business plugin. What does it change?**

It adds two data sources behind the skill's sales brief: Shopify and Stripe. The file is `small-business/skills/content-strategy/reference/v2_sources.md` in the GitHub repository anthropics/knowledge-work-plugins, and it opens by saying "More signal behind the brief. The brief itself is unchanged in shape." Shopify supplies product-level detail such as per-SKU sales and inventory, while Stripe supplies subscription and recurring revenue where the business has any. An owner still receives the same kind of document, a strategic brief on what to push, what to offer and what to hold, with more data informing it.